Claude Platform on AWS, Amazon Bedrock and Amazon Bedrock (bedrock-runtime) all let every Claude model process PDFs, with different APIs and source rules:

| Offering | APIs with PDF support | Condition |
| --- | --- | --- |
| Claude Platform on AWS | Messages API, Managed Agents | None listed |
| Amazon Bedrock | Messages API, Managed Agents | Base64 sources only |
| Amazon Bedrock (bedrock-runtime) | Messages API | Base64 sources only |

A base64 source is a PDF encoded as base64 data and sent within the request.